**Q: I'm new to security work. A colleague said the Defense.com plugin for Claude has some kind of practice mode where you answer questions and can ask for hints. Did I understand that correctly?**

You did. Defense.com Threat Analysis, the Claude marketplace plugin that links Claude to a Defense.com portal, includes interactive security training sessions along with its threat queries. Four tools belong to these sessions:

- `start_training_session`
- `submit_training_answer`
- `get_training_hint`
- `get_training_session_status`

As the names indicate, they cover starting a session, submitting an answer, getting a hint and checking the status of a session. The term to look for on the plugin's marketplace listing is "interactive security training sessions".